A newsletter writer is finishing an issue tonight. She needs a picture of a tweet she is quoting, a capture of a company's homepage and a simple chart comparing two products, and she has no time to lay anything out.

The Orshot connector for Claude offers ready-made utility templates for jobs like these. They need no design work, so she can start instantly instead of building a template first. The set includes tweet screenshots, website captures, bar and comparison charts, app store screenshots, phone mockups and background removal, and Orshot's listing says there are more.

After connecting Orshot and authorizing with her Orshot account, she asks Claude to render a tweet screenshot, a website capture and a comparison chart from those utility templates, supplying the content for each.